Wanting to know whether her third graders can use an idea rather than repeat the afternoon's activity, a science specialist looks for a closing check that takes only a few minutes. In the grades 3–5 science structure of Anthropic's `k12-lesson-plan-creation` skill, this is the Exit Ticket, 3–5 minutes long. It presents a new small phenomenon, not the one students investigated. Students apply the day's CCC (crosscutting concept) or DCI (the core science idea) in response to the prompt "Use what you figured out today to explain why ___." Since the event is new, an answer has to apply the idea instead of retelling the investigation. The teacher then sorts responses into three groups: *Got it*, *Almost there* and *Needs re-teaching*.